**Null `api_key_id` on Managed Agents usage**

*Our backend starts Claude Managed Agents sessions with a workspace key. I expected that key's ID in the legacy Usage and Cost API usage report, but `api_key_id` is null and so is `account_id`. Did attribution break?*

Attribution is working as designed. When a Managed Agents (beta) session is started with a workspace key, or by a deployment, the legacy usage report records it under an Anthropic-managed service account. For that usage, both `api_key_id` and `account_id` are `null`.

Group the report by `service_account_id` to see it. The value is the service account's ID, in the form `svac_...`. By contrast, `account_id` identifies the member for sessions started in the Console or with a personal key scoped to a single workspace.